**Pointwise rubric: three things in, two things out**

A pointwise rubric grader is a second Claude call used to evaluate a Claude app.

- **It reads:** the case input, one output from the app, and the rubric (the written quality criteria).
- **It returns:** a score and a short explanation.

The method is meant for open-ended outputs. Summaries, explanations and drafted emails are typical: no single correct answer exists for them, yet the criteria for a good one are clear enough to write down.